A video-captioning service on self-hosted Claude Managed Agents 0.20.0 has several jobs in progress, plus a recurring summary job. The team must redeploy an older release and is unsure whether to carry the open jobs across or tear down the recurring one.

The answers differ. The captioning sessions use async tools, and the turns of such a session can fail on the old release. While 0.20.0 is still running, the team lets each session that uses async tools finish and then archives it.

The recurring summary is a scheduled deployment. Scheduled deployments can be left exactly as they are, so nothing needs deleting. They don't run on the old release, however, so the team should expect no summaries from that schedule until the deployment is upgraded again.